Lucía, a front-end developer, often has a long conversation with Claude going in the middle of the afternoon. She wants an automatic 3pm code review, but she wonders whether it will land inside that conversation, or whether she must leave a session open for it to fire.

Neither is the case with a local scheduled task in Claude Code Desktop. While the app is open, Desktop checks the schedule every minute. When a task is due, it starts a fresh session on her machine, independent of any manual sessions she has open. The review gets its own session, and no open session is required.

What Lucía does need is the desktop app running and her computer awake at that time. To read the result, she opens the task's detail page and clicks the run in the **History** list. The feature requires Claude Desktop 1.1.5368 or later.